An agency builds internal automation for several retail clients. Over months, engineers noted the IDs of their agent setups in a shared spreadsheet that has drifted out of date. A new admin page should ask the platform what exists and show details when someone clicks a row.

The setups in question are environments in Claude Managed Agents, a beta API. An environment holds configuration such as its type and networking rules, and a session refers to one through `environment_id`. The Ruby SDK has one method to list them and another to fetch a single one:

```ruby
# List environments
environments = client.beta.environments.list

# Retrieve a specific environment
env = client.beta.environments.retrieve(environment.id)
```

`list` can be called with no arguments and fills the overview table. `retrieve` takes the environment ID, which begins with `env_`, as a positional argument and serves the detail view for that one environment.